A tech lead inherits a Claude Code plugin called `formatter` from a colleague who has moved teams. She wants one overview of what it contains and what it costs, without opening each file.

Running `claude plugin details formatter` in her shell, with the plugin loaded (installed, in a skills directory, or passed with `--plugin-dir`), prints that overview. It begins with the plugin's name, version, description and source:

```text
formatter 1.0.0
  Description: Formats and lints code on save
  Source: formatter@my-marketplace
```

A component inventory follows, listing skills, agents, hooks, MCP servers and LSP servers. After that come the permissions, then the projected always-on token cost (what the plugin adds to every session), and finally a rounded per-component table. She should read the numbers as approximate, because the token counts are estimates and may differ from actual usage.